**Two Claude Tag channels failed to delete through Terraform. One gave `slack_channel_enabled`, the other a `400` with no code. Same fix for both?**

No, the causes differ. The first channel has Claude on, so applying `enabled = false` before the removal solves it. The `400` with no error code means the second channel has a setting that stops the API from removing it, and turning Claude off makes no difference.

For that one, stop managing the channel in Terraform, with a `removed` block or with `terraform state rm` before deleting the resource block. Then ask an organization owner to remove it in claude.ai. Both errors come from the Claude Tag API, which is in beta and open to Claude Enterprise organizations only.